**Worked example: choosing a charity with Daffy MCP**

Suppose a Daffy member wants to make a gift and has added the Daffy MCP plugin to Claude. Daffy, as its Claude marketplace listing describes it, is a donor-advised fund, a single account for all of a person's giving. This member put stock into the fund earlier; cash and crypto are the other two options the listing names. The listing says that the tax deduction comes when the member contributes, that the fund can be invested to grow tax-free, and that the member can give to any of 1.5 million+ US charities when ready.

*First question: "How much can I give right now?"* Daffy MCP supports this request, along with a request for the fund's balance. The member might follow up by asking how the fund is invested and how it has performed, which the plugin also covers.

*Second question: "Find charities that work on literacy."* This is a search by cause. The plugin searches 1.5M+ US nonprofits by cause or by name.

*Third question: a lookup of one organization.* If the member already has a nonprofit's EIN, they can look that organization up by it directly. For a charity, the plugin provides its mission, location, website and Daffy profile.

All three questions go through the member's existing Daffy account and normal login. On whether asking alters the account, the listing states: "Read-only questions never change anything."